**Beginner's question:** People say Amazon Bedrock can route my Claude requests in two different ways. What are they, and where do I pick one? I can't find a routing parameter in the request.

**Answer:** You pick through the prefix on the model ID. Bedrock has global endpoints and regional endpoints for Claude. A global endpoint uses the `global` prefix, as in `global.anthropic.claude-opus-4-6-v1`, and routes requests dynamically for maximum availability. A regional endpoint guarantees that data is routed through specific geographic regions, and its prefix is named after the geography: `au` is Australia and `jp` is Japan, for example. Models differ in which endpoint types they offer, so check the table of API model IDs for your model before choosing a prefix.